A university research office has closed out a grant project, and the systems analyst is clearing away the access groups that the project left behind in the office's Claude Enterprise tenant. The office has a directory connected, and some of those groups were provisioned by its identity provider.

Delete RBAC Group, in the Claude API's beta Organization endpoints, removes a group by its ID:

```
DELETE /v1/organizations/rbac_groups/{rbac_group_id}
```

There is a limit on groups with source type `"scim"`, the type given to groups provisioned by an identity provider. They cannot be deleted via the API while a directory is connected. Because this office's directory is connected, her cleanup script should leave the `"scim"` groups out of its delete calls.